Claude for Outlook, the Claude add-in for Microsoft Outlook, summarizes long email threads under three headings: decisions made, open items, and who owes what. The summary includes per-email citations. The add-in also reads `.docx` and `.xlsx` attachments inline, so the user does not need to open them. Attachment reading may fail in Outlook on the web with Chrome or Microsoft Edge at version 137 or earlier, and in Outlook on Windows with the Microsoft Edge WebView2 Runtime at version 137 or earlier.